Five hundred characters is all the room an Inference hooks server has to explain a block; longer text is truncated at that length. The explanation is shown to the end user whose request was stopped, and your AI security server supplies it with its deny verdict. For developers building such a server for a Claude Enterprise organization (the only kind with access to Inference hooks), the field that carries this user-visible message is `deny_reason`.